**How do I check which Claude Code managed settings mode my organization is using, through the API?**

Send a GET request to the Get Claude Code Managed Settings Configuration endpoint, which belongs to the beta organization section of the Claude API:

```
GET /v1/organizations/claude_code/managed_settings/configuration
```

The call retrieves two things about your organization: its Claude Code managed settings mode and its RBAC Group order. The mode has two variants, an organization mode and an RBAC Groups mode. Both values come from this one endpoint, so a single request tells you the current mode and how the RBAC Groups are ordered. To change either value, you use the same path with the POST method.